**Steering Claude mid-run in the Ruby tool runner**

*So I've got the beta tool runner from the Anthropic Ruby SDK humming along, and sometimes I'd love to jump in with a quick correction, like a user interrupting. Do I have to stop everything and build a new runner with an extra message?*

You can keep the same runner. The method `#feed_messages` injects your own messages mid-conversation to guide it. A typical place to call it is inside an `#each_message` block, which receives each message after Claude responds. This example checks the reply's text blocks for a phrase and adds a user message when it finds one:

```ruby
runner.each_message do |message|
  if message.content.grep(Anthropic::Models::Beta::BetaTextBlock).any? { |block| block.text.include?("let me") }
    runner.feed_messages({role: :user, content: "Say 'allow me' instead"})
  end
end
```